Can you pull a log of every connection that a Claude Enterprise cloud session tried to open? Not through the Compliance API, which has no endpoint for attempted network connections. When a chat continues in a session in the cloud, network activity can be seen in just one way: by reading the tool calls and the tool results that the Compliance API endpoints return.